**Q: I advise undergraduates and am deciding whether to recommend AI Fluency for Students. I know it teaches the 4Ds framework. What else do students come away with?**

Besides the 4Ds, which is a framework for thoughtful AI interactions that are effective, efficient, ethical and safe, Claude Academy's AI Fluency for Students course gives learners three things:

- An approach to AI-augmented learning that enhances rather than replaces their own talent, effort and education.
- An approach to AI-augmented career thinking and job seeking that maintains authenticity while helping them communicate their unique experiences more effectively.
- A personal AI policy that reflects their individual values.

The course presents that policy as setting a student up as an AI leader as well as a responsible AI user.